**Q: What do I alert on for failed turns in Claude for M365 telemetry?**

Use two attributes on `agent.query`, the root span that Claude for Excel, PowerPoint, Word, and Outlook send to your custom OpenTelemetry collector once per user turn. When a turn fails, the span carries `error.name`, which is the exception class name, and `agent.query_phase`, which is the phase the turn was in at failure. Grouping by the pair shows which kind of error occurred and at which stage.

The span is sent when the turn ends, and an error that ends the turn triggers that send. Delivery is only best effort when the task pane closes or reloads in the middle of a turn.